**iOS Simulator tools under a required sandbox**

An organization can require the Claude Code sandbox by setting `sandbox.enabled` to `true` and `sandbox.allowUnsandboxedCommands` to `false` in managed settings, and still want Claude to work with the desktop app's iOS Simulator pane. The managed key that permits this is `allowMobileSimulatorToolsOutsideSandbox`. The tradeoff is that any build or app Claude launches through the simulator tools is not sandboxed. Only the desktop app acts on the key, from Claude Desktop v5.1231.0 onward; in the terminal CLI it has no effect.